**What stays the same when leaving the Claude Enterprise reports**

Before touching any code, a developer at a furniture manufacturer drafts a ticket asking for a new key and a rewrite of her date-splitting and paging helpers. She is moving from the legacy Claude Enterprise usage and cost reports to the beta Usage and Cost Analytics API, and most of the ticket is unnecessary. These carry over:

* the existing key and the organization-level rate limit
* the earliest date, the 456-day lookback and the 31-day span
* the cursor rules for paging, and the `data_refreshed_at` timestamp
* the metric and amount fields, and the user `actor` fields
* filter and dimension names and values, with two exceptions

The exceptions are `user_ids[]`, which becomes `actor_ids[]`, and the Claude Tag product value, which changes from `claude-tag` to `claude_tag`. Only one header is new:

```
anthropic-beta: analytics-usage-cost-2026-08-24
```

The response shape does change, from time buckets to rows, so her parser still needs work.